**Design Note: Making Renewal Prep Repeatable in Claude Cowork**

*Goal:* a negotiation brief should exist before the vendor's account executive books the renewal call.

*Base skill.* The Operations plugin for Claude Cowork ships with `/vendor-review`, a skill that evaluates a vendor through cost analysis, risk assessment and a recommendation. It is already set up to diff two contract versions into a redline table and to convert usage and comparables into leverage.

*Standing context.* We create a Cowork project from the procurement folder. Our fallback positions and standard contract terms then stay attached for every renewal.

*Customization.* A plugin skill is a starting point. After finishing one renewal, a few minutes of conversation adapts it to our standards, or saves the work as a skill of our own:

```
Make what we've done in this task so far into a skill, or edit the /vendor-review skill with my feedback.
```

The customized `/vendor-review` carries our standard fallback positions, our redline format and what Legal will and won't accept. We share it with teammates so each category owner enters renewals with the same prep.

*Trigger.* Recurring tasks are created by typing `/schedule` in the prompt or by opening Scheduled in the Cowork sidebar:

```
/schedule Every Monday at 9am, check the contracts spreadsheet for any vendor renewing in the next 60 days, run /vendor-review against that vendor's folder, and write the brief to Procurement/<vendor>-renewal-<year>/.
```

Each week the task finds vendors renewing within 60 days, runs the skill on each and writes the redline and brief to that vendor's folder.